Dev, a founder preparing to test a new onboarding design, wants to know which tools carry a test from idea to outcome before he starts. The TheySaid plugin for Claude, which runs AI-powered usability tests on live apps, prototypes and designs, lists these tools for setting up and running tests:

```
propose_usability_test
launch_usability_test
relaunch_usability_test
prepare_design_snapshot
check_design_snapshot
get_test_status
get_test_results
```

The names follow the stages he cares about. `propose_usability_test` and `launch_usability_test` concern proposing and starting a test, and `relaunch_usability_test` concerns running one again. `prepare_design_snapshot` and `check_design_snapshot` relate to design snapshots, while `get_test_status` and `get_test_results` relate to a test's progress and its results.